The claim that an analysis system's outputs hold no identifiable private information needs to be checked, and Anthropic checked it in three ways: by testing, by auditing and by benchmarking, all done extensively. The system validated this way is Clio, in its use for research and for aggregate analysis of how Anthropic's products are used. The safety-focused version of Clio is different, since its results can be linked to individual accounts.